After every match, an amateur football league's app posts a write-up that Claude generates from the score sheet using the developer's fixed instructions. A second tab lets club managers chat with Claude about anything. The developer would like to put one label on the whole app, based on the write-up, since it gets most of the traffic.

Claude Platform asks for a separate classification of each offering in a product. An offering is promptable when end customers (your own customers) give open-ended instructions and get open-ended output, and non-promptable when the product reliably limits either or both. In a product with a fixed recap and an open chat, the chat is promptable even though the recap isn't. The app therefore needs two classifications if it offers Enterprise Frontier Safeguards (EFS) or, on certain models, zero data retention (ZDR).